**Asking for two people on every change**

One rule is enough to ask for two people on every change in a GitHub repository:

```yaml
# .claude/approvals.yml
version: 1
mode: observe
rules:
  - purpose: "A change takes two people, and Claude doesn't approve."
    paths: ["**"]
    verdict: { claude: comments, seats: 2 }
    advisory: [claude/code_review]
```

This YAML is a policy for Claude Approvals, the pull request check that Team and Enterprise organizations can use in public beta. With `mode: observe`, the check shows what the policy would decide without enforcing it. A policy is a list of rules under `rules`, and its file path is `.claude/approvals.yml`.